**How do I turn on tool search in the Claude API? Is there more than one kind?**

There are two variants of the tool search tool, the server-side tool that lets Claude find and load tool definitions on demand. You enable one by adding an entry with a `type` and a `name` to the `tools` array of your request.

The regex variant:

```json
{"type": "tool_search_tool_regex_20251119", "name": "tool_search_tool_regex"}
```

The BM25 variant:

```json
{"type": "tool_search_tool_bm25_20251119", "name": "tool_search_tool_bm25"}
```

They differ in how Claude phrases its search: regex patterns for the first, natural language queries for the second. Notice that the date suffix `20251119` belongs to the `type` only and is absent from the `name`. Claude 4.5 and later models support both variants.